Halfway through building an upload form in Claude Code, a bootcamp student named Tomás sees work halt and this message appear:

```text
● Learn by Doing

Context: The upload form is in place and calls validateFile() before accepting a file. Size and type checks work for images, but the switch statement has no handling for documents yet.

Your Task: In upload.js, implement the case "document" branch inside validateFile(). Look for TODO(human).

Guidance: Decide on a size limit for documents and whether the file extension has to match the MIME type. Return {valid: boolean, error?: string}.
```

Nothing is broken. His session uses Claude Code's Learning output style, a built-in set of response instructions that hands some code to the user. Claude marks the spot with a `TODO(human)` comment in the file, sends this request, then stops and waits. Context describes what is already built, Your Task says what to write, and Guidance lists what to weigh.

Tomás writes his code at the `TODO(human)` comment and tells Claude he's done. Claude replies with one `Insight`, a short explanatory block about his code, and continues the task.